`inference_data_privacy` marks the workspace requests on which the `ant` CLI and the Anthropic SDKs (Python, TypeScript, C#, Go, and others) leave out the beta header for Enterprise Frontier Safeguards (beta). Attaching and detaching customer-owned storage are such requests, so pass `efs-2026-10-01` yourself. In the CLI, add this flag:

```bash
--beta efs-2026-10-01
```

The credential and `anthropic-version` are sent for you. Requests on an External Storage, Anthropic's record of your bucket, also get `anthropic-beta: efs-2026-10-01` automatically.